A contributor who expects new files to load on their own adds one to the Anthropic Ruby SDK and wonders why nothing picks it up. The `anthropic` gem has no autoload. `lib/anthropic.rb` is one explicit `require_relative` list, and users `require "anthropic"` themselves, so she adds her file to that list in dependency order.

Her new code also uses a part of Ruby's standard library that the gem hadn't used before, which takes a second step: a newly used stdlib goes into `manifest.yaml`. There is a catch. The Steepfile, which configures the Steep type checker, loads each entry in `manifest.yaml` as an RBS library. A stdlib without RBS signatures must therefore also go in the Steepfile's exclusion list, or `steep check` fails.